**`CompletableFuture<Message>` as the result of an async `messages().create(params)`**

`java.util.concurrent.CompletableFuture<Message>` is what the Anthropic Java SDK returns for a non-blocking message request to the Claude API. Two expressions produce it. On a synchronous `AnthropicClient`, `async()` goes in front of the service method. On an `AnthropicClientAsync`, built up front with `AnthropicOkHttpClientAsync.fromEnv()`, the ordinary call is already asynchronous. Below, `params` is a `MessageCreateParams` request object.

```java
// When client is an AnthropicClient
CompletableFuture<Message> message = client.async().messages().create(params);
```

```java
AnthropicClientAsync client = AnthropicOkHttpClientAsync.fromEnv();
CompletableFuture<Message> message = client.messages().create(params);
```